SuperLawyer is an AI legal assistant built by the South Korean company Law&Company on the Claude Platform. Anthropic's customer case study describes it as South Korea's first AI legal assistant. The product is powered by Claude and helps lawyers reduce the time they spend on legal research and document preparation, while maintaining high accuracy for sensitive legal work.